**Questions and answers on the manifest and file rules of claude-for-legal**

*Where do the rules come from?*
The Claude Code plugin marketplace anthropics/claude-for-legal follows the conventions that `anthropics/claude-plugins-official` enforces in CI. Its CLAUDE.md asks contributors to run the equivalent checks on their own machines before opening a PR.

*Which check is authoritative?*
Schema validation with `claude plugin validate` is the source of truth. It has three targets: `.claude-plugin/marketplace.json`, each plugin directory containing `.claude-plugin/plugin.json`, and `external_plugins/cocounsel-legal`. Numbered marketplace invariants apply on top of the schema.

*What makes a plugin name valid?*
Under invariant I11, `name` must match this pattern:

```
^[a-z0-9][a-z0-9-]{1,63}$
```

Invariant I2 adds that two plugins cannot have the same name.

*What limits apply to a description?*
Invariant I3 sets its length at 10–2000 characters and rules out whitespace at the start or end. Invariant I10 bans hidden Unicode, meaning zero-width characters and bidi controls, from both `name` and `description`.

*What may a plugin's `source` field contain?*
By I9, a path or URL there must be free of shell metacharacters and of `..`. By I8, a vendored `source` of the form `"./<dir>"` must lead to a directory that has a `.claude-plugin/plugin.json` in it.

*How should files be formatted?*
JSON and `.mcp.json` files are indented by 2 spaces. Text files finish with a newline and have no trailing whitespace. Aligning the pipes in a Markdown table is optional, but the column count has to be consistent.